Trying a change that the hook is supposed to block is the test to run after setting a Claude Code hook in the Enterprise Admin Console. Silence from Claude Code isn't evidence that the JSON is right, as two kinds of typo produce no warning. One is a misspelled matcher. The other is a misspelled name inside the hook, for example `onfailure` typed in place of `onFailure`. Hooks from the console apply on Claude Code 2.1.336 or later.